**Where a containerized MCP Inspector puts secrets**

No OS keychain exists inside a container, so the MCP Inspector image (`ghcr.io/modelcontextprotocol/inspector`) picks its secret store according to whether `/home/node/.mcp-inspector` has a volume:

| Volume on that path | Store | After a restart |
| - | - | - |
| Absent | Memory | Lost; session only |
| Present | File on the volume, mode `0600` | Kept |

The persistent file is named `secrets.json`. Its contents are unencrypted when the Inspector has been given no key.